The Brand Voice Documentation Framework in the `brand-review` skill of Anthropic's Marketing plugin sets a count of 3-5 for two items. Voice attributes, which define how the brand communicates, each need a statement of what the attribute means in practice, what it does not mean (to prevent misinterpretation) and an example. Core messaging pillars, the key themes the brand consistently communicates, are recorded with their hierarchy and with how each pillar connects to audience needs.